**`thinking` and `redacted_thinking` blocks**

`thinking` and `redacted_thinking` are the two kinds of thinking block that a Claude API response can contain. A `thinking` block carries a signature and can show a summary of Claude's reasoning. Thinking can be streamed, and an application that streams should build the message with the SDK's helper so that the `signature_delta` event is kept. Blocks go back to the API in later requests: send each assistant turn exactly as it came, `redacted_thinking` blocks included. An empty block that has a signature is valid and is returned like any other.